Claude Tag's getting-started DMs to Slack workspace members can be sent from the admin page as well as at launch. The action is **Notify members now**, followed by a confirmation, and the label **Members notified** shows that the messages have gone out. Both appear on the row titled **Let people know they can talk to Claude**, which matches the notification toggle on the launch step. The row exists unless the pairing covers an entire Slack Enterprise Grid.